The `Authorization` header carries a Developer API key on a direct HTTP request to the Claude API, with the key placed after the word `Bearer`. An older option, the legacy `x-api-key` header, can hold the key instead. A request should use only one of these two headers. A Messages request authenticated through `Authorization` looks like this:

```http
POST /v1/messages
Authorization: Bearer YOUR_API_KEY
anthropic-version: 2026-10-21
content-type: application/json
```